For a project on Google Cloud's Agent Platform, Enterprise Frontier Safeguards uses Cloud KMS keys and Cloud Storage buckets, and both can be set through an API. Anyone planning such a change should account for one requirement: setting either a bucket or a key needs approval from Anthropic. The interface for this task is the data controls API, which is in beta.